**What does `sessions.create` really do in Claude Managed Agents?** I pictured it booting a container, mounting my files, and only then complaining about bad inputs.

The order differs from your picture. The create call (`client.beta.sessions.create` in the TypeScript SDK) resolves the session's resources, meaning attached files, GitHub repositories and memory stores, while the session is being created. A wrong `file_id` or a repository that can't be reached therefore shows up as a problem with that call, not partway through a run. What creation doesn't do by itself is provision the sandbox or begin work. Unless you seed the session with `initial_events`, it is merely registered, and the sandbox starts when the session first needs it.